**I've written PRDs for years, and my rule is that acceptance criteria describe what the user sees happen, never how engineers build it. Does Anthropic's write-spec skill agree?**

Yes. The write-spec skill, part of Anthropic's product-management plugin, says to "Be specific about the expected behavior, not the implementation". It pairs that with a second rule: each criterion should be independently testable, so that it can be checked on its own.

The skill's Given/When/Then example stays on behavior throughout:

- Given the admin has configured SSO for their organization
- When a team member visits the login page
- Then they are automatically redirected to the organization's SSO provider

That example names a precondition, a user action and an expected outcome, and it says nothing about how the redirect is built.